**I thought each request rewrites the cache a little, so creation tokens should never be empty. Am I wrong?**

You are, for a plain hit. Take a Claude Messages API request whose system message ends in a block marked `"cache_control": {"type": "ephemeral"}`, with an unmarked user message. When you send that system message again within the cache lifetime (5 minutes by default), no new cache entry is created, so `cache_creation_input_tokens` is 0.

The tokens appear elsewhere in `usage`. `cache_read_input_tokens` equals the number of tokens in the entire cached system message, and `input_tokens` counts only the user message, just as it did on the first request.